A developer running a coding agent on a chess server's codebase knows that the agent writes and executes its own scripts. He hesitates to hand over a GitHub credential, picturing one of those scripts printing it or sending it elsewhere.

Claude Managed Agents (beta) keeps the credential out of reach. The `authorization_token` of a `github_repository` session resource, the entry that clones a repo into the session container, is never placed inside that container. `git pull`, `git push` and GitHub REST calls against the attached repository are routed through an Anthropic-side git proxy, which injects the token after the request leaves the sandbox. Code running in the container, including anything the agent writes, cannot read or exfiltrate it.

In practice, he passes the token as `authorization_token` in the `resources` entry at session creation, and the agent runs ordinary `git` commands through `bash`.